**Listing tools and resolve_filter_name in the Brightflag plugin for Claude**

The Brightflag plugin for Claude connects Claude to Brightflag, an Enterprise Legal Management platform. Among the 18 tools on its Claude marketplace page are listing tools, whose names begin with `list_`, for departments, entities, geos, users and vendors:

```
list_departments
list_entities
list_geos
list_users
list_vendors
```

The plugin also provides a tool named `resolve_filter_name`, the only one of the 18 whose name starts with `resolve_`.